Loops, a plugin in the Claude marketplace for working with Loops without leaving Claude, provides four tools. Its listing names them in this order: `describe`, `execute`, `search` and `teams`. The tool list appears under the heading "Tools" on the plugin's page, whose tagline is "Run Loops with Claude".